**Showing an expand button only where it applies**

An expand button in an MCP App view, the rendered instance of the app's UI, is useful only where Claude offers `fullscreen` and the view isn't in that mode already. A view narrower than 600 pixels can also switch to a compact layout. One function handles both, run once after `await app.connect()` and again whenever the host context changes; registering that listener needs `@modelcontextprotocol/ext-apps` 1.4.0 or later. With `<button id="expand">` in the HTML, the TypeScript reads its values from `app.getHostContext()`:

```ts
import { App } from "@modelcontextprotocol/ext-apps";

const app = new App(
  { name: "example-app", version: "1.0.0" },
  { availableDisplayModes: ["inline", "fullscreen"] }
);
const expandButton = document.querySelector<HTMLButtonElement>("#expand")!;

function layOut() {
  const context = app.getHostContext();
  const size = context?.containerDimensions;
  const canExpand = context?.availableDisplayModes?.includes("fullscreen") ?? false;
  expandButton.hidden = !canExpand || context?.displayMode === "fullscreen";
  document.body.classList.toggle("compact", !!size && "width" in size && size.width < 600);
}

app.addEventListener("hostcontextchanged", layOut);
await app.connect();
layOut();
```